**`statusCode()`, `status` and `error.status()` for unlisted statuses**

`statusCode()` in Java, `status` in PHP and Ruby, and `error.status()` in Rust expose the HTTP status of a Claude API error in the Anthropic SDKs. They serve statuses that lack a dedicated error type, such as 402 (`billing_error`). Read `statusCode()` on `AnthropicServiceException` in Java, `status` on `APIStatusException` in PHP, and `status` on `APIStatusError` in Ruby. Rust's `error.status()` applies when no `ApiErrorKind` variant exists for the status.

```java
try {
    // call the Claude API
} catch (com.anthropic.errors.AnthropicServiceException e) {
    if (e.statusCode() == 402) {
        // billing or payment problem
    }
}
```